**Why a download has no `path` in the state report**

A download that shows up in the state report without a `path` has missed one of two requirements in the beta browser toolset for Claude. Either the file lies outside the configured download directory, or path exposure isn't switched on. The Anthropic SDK reports the location only when both are satisfied. The switch is `expose_download_paths` on `BetaLocalFilePolicy` in Python and `exposeDownloadPaths` on `BetaNodeFilePolicy` in TypeScript, and it has to be true.